Before anyone in an organization can ask Claude for a design or slide deck in Claude Desktop through a third-party provider, an admin has to switch the features on, since they start disabled. The order is Artifacts first, followed by one or both of the two features in Anthropic's November 19, 2026 beta: Design and Slides.